**Q: A background subagent in Claude Code started a long shell command and then ended its turn. Can that command still be running, and does anyone hear when it's done?**

Yes on both counts. A background subagent, which is one that works concurrently while you continue in the main conversation, can start a background Bash or PowerShell command and leave it running past the end of its own turn. The end of the subagent's turn therefore doesn't mean the command has finished.

When the command does end, Claude Code sends a notification to the subagent. Background commands are unavailable if you've set the `CLAUDE_CODE_DISABLE_BACKGROUND_TASKS` environment variable to `1`, since that setting turns them off.